Someone who wants to transcribe a podcast, edit a video, clean up a recording or cut clips from it, all while working in Claude, can find a plugin for those jobs in the Claude marketplace. That plugin is Descript. Its page, at claude.com/marketplace/plugins/descript, presents it as "a video and podcast editor you direct from Claude" and offers a button labeled "Add to Claude."